An exit code of 0 from `install.sh` at one start of Claude's virtual machine doesn't show what the script did, and it doesn't show that the EDR (endpoint detection and response) sensor is still running. In addition, anyone with root in the VM can report any value, since the VM supplies most of the attributes about itself. For both reasons, an administrator should read Claude Desktop's `lam_vm_edr_extension_install_completed` event as the VM's report rather than as evidence that the device is protected.